Account research, call prep, deal reviews, pipeline dashboards, and CRM updates are the parts of a seller's daily work that one Claude plugin covers with 37 skills. Anthropic gave that count in the Claude changelog on September 15, 2026, when the plugin became available in beta. The plugin holding those 37 skills is Salesforce in Claude, built with Salesforce.